**Q: Some token requests from our self-hosted Claude Managed Agents deployment arrive with no `scope`. Does that mean there's nothing to check?**

There is still something to check. The deployment sends a workload authorization grant, the signed JSON Web Token (JWT) that it trades for an access token, under the JWT bearer grant type defined in RFC 7523. The request's `resource` parameter names the MCP server, and its `scope` parameter says what the agent is requesting. When `scope` is absent, your authorization server's own default scope stands in, and you must confirm that the agent can have that default. You also confirm that the agent can use the MCP server in `resource`, whether or not a scope was sent.